**As an org admin, can I disable or narrow web access centrally? I'm wondering whether that reaches Claude Managed Agents sessions or breaks them.**

You can, on the **Capabilities** page of the Claude Console (https://platform.claude.com/settings/capabilities). An administrator can turn off web search or web fetch there, or restrict their domains, and those choices also apply inside Managed Agents (beta) sessions.

Turning a tool off doesn't end a session. Calls to that tool give the agent an error result, and the session carries on. Domain restrictions combine with the agent's settings: a search result or fetched URL has to clear both the organization's restrictions and the tool's own domain lists.